**I've always used Firefox and I assumed Claude could only browse properly through Chrome. Would the browser built into Cowork be a cut-down version for people like me?**

It isn't cut down. The built-in browser in Claude Cowork, which is part of the Claude Desktop app, has the same browsing capabilities as Claude in Chrome, the extension that lets Claude work inside your own Chrome browser. The difference is in what each one depends on. The built-in browser doesn't rely on your own browser at all, so it works regardless of what you normally use. You can keep Firefox as your everyday browser and still have Claude handle the web part of Cowork tasks.